**Q: I've set aside a sprint to build the process that pulls Managed Agents sessions onto our servers and runs the tools. We're a Python team on the Claude API. Is that estimate sane?**

You probably don't need to build it. That process is called an environment worker, and prebuilt ones ship in the Python, TypeScript and Go SDKs and in the `ant` CLI, where `ant beta:worker poll` starts it. If your sandboxes run at a provider, several publish their own platform guides, including Cloudflare, Daytona and Modal.

Keep the sprint only if you use Claude Models on Google Cloud (Anthropic managed). On that platform you write your own worker, which calls the Environments Work endpoints. Self-hosted sandboxes for Claude Managed Agents are in beta on both platforms.